**Signalling to MCP clients whether a tool is safe to auto-approve**

An MCP client may want to approve read-only tools automatically and ask for confirmation before destructive ones, and a server can give it hints for that. A tool that modifies nothing sets `readOnlyHint` to `true`; one that may delete or overwrite data sets `destructiveHint`. If a repeat call with identical arguments has no extra effect, `idempotentHint` applies. Talking to an external system, the case for most API tools, is marked with `openWorldHint`. The MCP TypeScript SDK runs the tool the same way whatever the values are. These four hints make up a tool's `annotations`, written like `annotations: { readOnlyHint: true }`.